**The spend report and cloud cost tools for Claude Code**

The spend report, found in an organization's analytics settings, supplies the per-user usage and spend numbers for Claude Code on Teams and Enterprise plans. Organizations that reach Claude through a cloud provider look elsewhere, because those providers expose spend through their own tools: AWS Cost Explorer, GCP Billing, or Azure Cost Management.